The config file of a catering-quote agent maps each cloud name, `bedrock` or `foundry`, to one list of models allowed to show step-by-step status notes. That lookup is too coarse.

The notes are progress updates, which Claude writes between tool calls and the Messages API displays in beta (`thinking.display` set to `"updates"`, beta `thinking-display-updates-2026-08-18`). Model support differs between variants of the same cloud:

| Platform | Models listed |
| --- | --- |
| Amazon Bedrock | 5 |
| Amazon Bedrock (bedrock-runtime) | 9 |
| Microsoft Foundry (hosted on Azure) | 3 |
| Microsoft Foundry (hosted on Anthropic) | 9 |

The config needs four entries instead of two. Claude Opus 5.6 shows why: it is listed on Amazon Bedrock (bedrock-runtime) and Microsoft Foundry (hosted on Anthropic), but not on Amazon Bedrock or Microsoft Foundry (hosted on Azure).